A support engineer at a video-captioning company has decided to remove an old attestation and looks for the menu that a teammate described. On this control there is only a small trash icon, and he wonders whether he lacks the rights.

On the Security posture page in claude.ai, a member who can attest can also clear an attestation. In the control's details, **Clear attestation** is in the actions menu at the end of the attestation's line. Some attestations have a button with a trash icon in place of that menu. An attestation that has ended on an automatic control or an information-only control is one of them.

The page asks him to confirm. Before doing so, he should know that clearing deletes the attestation's comment, including one that he cannot see, and that this cannot be undone.